**Hardened `docker run` example for an agent**

This `docker run` command is an example of a security-hardened container for Claude Code or an Agent SDK application:

```bash
docker run \
  --cap-drop ALL \
  --security-opt no-new-privileges \
  --security-opt seccomp=/path/to/seccomp-profile.json \
  --read-only \
  --tmpfs /tmp:rw,noexec,nosuid,size=100m \
  --tmpfs /home/agent:rw,noexec,nosuid,size=500m \
  --network none \
  --memory 2g \
  --cpus 2 \
  --pids-limit 600 \
  --init \
  --user 1000:1000 \
  -v /path/to/code:/workspace:ro \
  -v /var/run/proxy.sock:/var/run/proxy.sock:ro \
  agent-image
```

It drops Linux capabilities, restricts syscalls, makes the root filesystem read-only, cuts off external networks, caps resources, and runs as a non-root user. Two read-only mounts supply the code and a Unix socket connected to a proxy that runs outside the container.